**Telling apart changes to how skills are shared in Claude.ai**

Group-based sharing, organization-wide sharing and skill sharing itself are distinct Claude.ai settings, and the Compliance API feed (`GET /v1/compliance/activities`) reports a change to each under its own type. The old and new states come as `previous_value` and `current_value`, which hold true, false or null. Within a `ClaudeOrganizationSettingsUpdated` activity, the group-based setting maps to `claude_ai_skill_sharing_group_enabled`, the organization-wide one to `claude_ai_skill_sharing_org_enabled`, and the skill sharing setting to `claude_ai_skill_sharing_enabled`.